**`inline-tools-2026-09-15` includes reference-based changes**

`inline-tools-2026-09-15` is a Claude Messages API beta header with two effects. It lets a `tool_addition` block define a tool by value, and it also enables adding and removing tools by reference, where a block names a tool through a `tool_reference`. A request carrying it has no need for `mid-conversation-tool-changes-2026-07-01`. In the Python SDK, one entry in `betas` on `client.beta.messages.create` is enough:

```python
betas=["inline-tools-2026-09-15"]
```

The Claude API, Claude Platform on AWS, Claude Models on Google Cloud (Anthropic managed) and Microsoft Foundry accept this header.